The `anthropic-beta` header and the helper-telemetry header are comma-joined sets in the Anthropic C# SDK. Its contributor guide, CLAUDE.md, says to append and de-duplicate values instead of overwriting the header or emitting a second header line, and points to an existing merge helper in `Anthropic.Core`. Requests keep a single `User-Agent`. A helper or adapter that emits a feature needing a beta flag should add that flag automatically, merged with the caller's `Betas`.